# Code review: a Claude Code plugin eval case split across two files

This case for `claude plugin eval` (Claude Code v2.1.269 or later) uses `case.yaml`, `prompt.md`, and one grader, a pass/fail check on the run.

```yaml
# case.yaml
schema_version: "1.1"
name: fix-typo
context:
  history_file: earlier.jsonl
  add_dirs: [fixtures]
execution:
  max_turns: 40
  disallowed_tools: [Agent]
```

```markdown
<!-- prompt.md -->
---
max_turns: 10
owner: sam
allowed_tools: [Read, Glob, Grep, Skill]
disallowed_tools: [TaskStop]
---
Now fix the typo we discussed in README.md.
```

```markdown
<!-- graders/edited.md -->
---
type: regex
pattern: README
target: files
---
```

**Blocking: `owner`.** An unknown key in `prompt.md` frontmatter is an error. Move the note into `description` or `expected_outcome`, the two fields meant for humans and ignored at run time.

**Check: `max_turns`.** Where both files set a field, `prompt.md` frontmatter wins, so the cap is 10 and the 40 is dead. `disallowed_tools` is the one exception. Its lists combine, so both `Agent` and `TaskStop` are removed, and the entries must be exact built-in tool names. Graders stack as well: `graders/*.md` files are added after any listed in `case.yaml`.

**Blocking: tools.** The prompt asks for an edit. `allowed_tools` states what the case wants, but it can't reach past the read-only set, which takes `--allow-tools` on the run.

**Blocking: `target: files`.** That value lists only paths Claude created during the run, one per line. A file that Claude merely modified doesn't appear, and neither do file contents or scaffold-created files. Use `{ source: file, path: README.md }` to inspect the result.

**Fine: `context`.** Both fields are correctly placed, since they exist only in `case.yaml`. `history_file` resumes a `.jsonl` transcript from the case directory and makes the prompt the next user turn. `add_dirs` lets Claude read directories inside the case directory, with no write access.